**A familiar catalog name doesn't replace a plugin review**

Seeing that a Claude Code plugin is listed under a name reserved for Anthropic says nothing about what that particular plugin does, so the review before installation is still needed. The same holds for a plugin listed under a third-party name. The catalog in question is called a marketplace: every Claude Code plugin is installed from one, and Claude Code fetches the plugin from it.